`gcp_service_account_key` and `oauth2_jwt_bearer` are the two key-based types among Claude Tag Bundle credentials, the secrets Claude relies on to call outside services from Slack. The first accepts the key file of a Google Cloud service account. The second accepts a private key used in the OAuth 2.0 JSON Web Token (JWT) bearer flow. You add either one with the Claude Tag API, a beta available to Claude Enterprise organizations alone.